**Q: Finished the Microsoft Entra wizard in the Claude Console, then learned the JWT lifetime is too low. Delete the issuer and redo it?**

Keep the issuer. Rerunning the **Connect workload** wizard would give the same result, because its **Microsoft Entra** tile creates the issuer with `max_jwt_lifetime_seconds` at `7500` and has no field for changing that during creation. The value is edited afterwards, in one of two ways:

- Open the **Issuers** tab at `platform.claude.com/keys/workload-identity` and edit the issuer.
- Update the issuer through the Admin API.

For Azure managed identities, raise it to `86400`, since their tokens span up to 24 hours between `iat` and `exp`. The higher limit also lengthens how long a leaked Entra token can be exchanged for a Claude API access token.